**Telling apart HTTP 400 responses from the IP Allowlist API**

Six different errors share HTTP status 400 in the beta IP Allowlist of the Claude API, and the `error_code` field distinguishes them. That code appears on the error and again inside its `details` object, as in this case:

```
error_code: "ip_allowlist_too_many_ranges"
details: BetaIPAllowlistTooManyRangesErrorDetails
  error_code: "ip_allowlist_too_many_ranges"
  max_ranges: number
```

Besides `ip_allowlist_too_many_ranges`, the codes are `ip_allowlist_would_lock_out`, `ip_allowlist_too_many_changes`, `ip_allowlist_range_too_broad`, `ip_allowlist_duplicate_range` and `ip_allowlist_cannot_remove_last_range`.